Ravi teaches high-school maths and tinkers with Python on weekends. He wants to send a simple arithmetic question to Claude through his AWS account, and he has the question as a plain string. He's unsure how to package it.

With Claude on Amazon Bedrock, input travels as a user message, which is a dictionary with two keys. `role` is set to `"user"`, marking the content as input for the model. `content` is a list, and his question sits inside it as a block with a `text` key:

```python
user_message = {
    "role": "user",
    "content": [
        {"text": "What's 1+1?"}
    ]
}
```

The list exists because one message may combine text with images or other media. Ravi then places this dictionary inside the `messages` list that he passes to the `converse` method of the boto3 Bedrock Runtime client, along with a `modelId` naming the model.